**Does removing a destination in the Console touch Google Cloud?**

Your bucket stays in your Google Cloud project, and so do Anthropic's grants, after you remove a storage destination in the Claude Console. The destination is only Anthropic's record of a bucket registered for customer-owned storage, an Enterprise Frontier Safeguards (beta) feature. Removal is possible while the destination shows **Needs setup** or **Ready**. The control for it is **Delete**, in that destination's row menu under **Storage destinations**.